Over a full year, a researcher who has planned a project is advised to examine the planning process itself, evaluating it and refining it. The other year-long tasks are to carry out the project as planned, to apply the problem-selection frameworks at moments of being stuck, and to update the living documents, which are the planning files maintained throughout the work. This first-year guidance comes from Skill 9, the Meta-Framework, within the scientific-problem-selection skill of the bio-research plugin in Anthropic's knowledge-work-plugins repository.